While reviewing a pull request for a radio station's playlist automation, a new hire notices the string `computer-use-2025-11-24` beside a call to Claude Opus 4.7 and asks whether the leftover date can be deleted.

The string has to stay, because it is a beta header. On the Claude API, beta headers give access to experimental features and new model capabilities before they become part of the standard API. Here it unlocks the computer use tool, which lets Claude see a desktop through screenshots and operate the mouse and keyboard. Claude Opus 4.7 has that tool only in beta, through the `computer_20251124` version, so each request must carry the header. A second header of the same kind, `computer-use-2025-01-24`, does the job for Claude Haiku 4.5. Bash or text editor tools in the same request do not need either header.